The IT lead of a publishing house wants to offer a rights-database connector to all staff, although only the licensing team will use it. She doesn't want it in every editor's sessions from the start.

Her company runs a third-party (3P) deployment of Claude Desktop, and v4.29.0 (2026-10-27) added a key for this case: `defaultState` on remote `managedMcpServers` entries, which define the MCP connectors that an administrator provides. If she sets `defaultState` to `off` on the rights-database entry, the connector is provided but stays out of each person's sessions. A licensing specialist who needs it turns it on under Connectors in the + menu.

Care is needed with a connector that people already use. Adding `off` to such an entry turns the connector off for everyone who has not switched it on.